A developer of a PHP quiz generator adds a debugging hook that logs Claude's raw replies. The log looks fine, but the SDK can no longer decode those responses.

The hook is middleware, code that the Anthropic PHP SDK runs around each HTTP request, and it consumed the response body. Middleware that reads a body has two ways to leave it usable: rewind it, or return `$response->withBody(...)` carrying a new body. For a client that makes non-streaming calls:

```php
$dump = function ($request, \Closure $next) {
    $response = $next($request);
    $body = $response->getBody();
    error_log($body->getContents());
    $body->rewind();
    return $response;
};

$client = new Client(requestOptions: ['middleware' => [$dump]]);
```

Streaming is different. A streaming body, such as one from `$client->messages->createStream()`, cannot be rewound, so middleware has to return it without reading it. The hook above must not touch those bodies.